**Expected outputs for a canonicalization unit test**

Code that rebuilds entries for Anthropic's beta Access Transparency transparency log should produce the base64 leaf hash `onAlpkDfdXmHPvbffiTpHAgBacf/mJCzTfNDibDrYp4=` from `SHA-256(0x00 || entry)`, where the entry is the version byte `0x02` plus this JSON in UTF-8:

```json
{"accessed_at":"2025-07-08T18:39:58Z","accessor_department":"Trust & Safety","actor":{"email_address":null,"type":"anthropic_actor"},"created_at":"2025-07-08T18:40:00Z","id":"activity_01GPXmAhizavrUuoXNn3tzeA","organization_id":"org_015gtSHLz269eTwgrH8NX5yk","organization_uuid":"25f6429a-3293-49bf-afed-cb312911554b","reason_code":"safety_review","resource_details":{"id":"msg_01HXAMPLE12345678","parent":null,"type":"message"},"type":"anthropic_access","user_profile_id":"uprof_01H7Z9W1CEpdPaGUP2rbg1XD","workspace_id":"wrkspc_01PaGUP2rbg1XDh7Z9W1CEpd"}
```

No other version is rebuilt while `user_profile_id` is present. For the event served without that key, two entries differ only in their first byte: `0x02` yields `1iKC1LbEakcNTfp8OwW4LtItQu4+/K/pzaDDLVIA5XE=` and `0x01` yields `6ro7vTcFq+sYDZiiGvZaFetUIoMSLig3DGDrCKK1HFU=`. These three hashes are the test vectors for event `activity_01GPXmAhizavrUuoXNn3tzeA`.